**Troubleshooting: the message history shrank to one message and earlier tool results are gone**

*Applies to:* Python agents that use the Anthropic SDK (0.74.1 or later, Python 3.11 or higher) with `tool_runner` and the `compaction_control` parameter. This entry concerns SDK-based compaction, not the server-side compaction recommended for Opus 4.6.

*Symptom.* Partway through a long run, the message count drops sharply, input tokens fall on the next turn, and the agent no longer has the full text of a draft or search result from earlier work.

*Cause.* This is automatic context compaction working as designed. When usage exceeds the configured threshold, the SDK inserts a prompt asking for a summary, Claude returns one wrapped in `<summary></summary>` tags, and the SDK then wipes the history and proceeds from that summary alone. The tags only guide the model and are not parsed.

*What a normal event looks like.* In the Claude Cookbook run published on November 24, 2025, the second compaction reduced 15 messages to 1, and input dropped from 4,914 tokens (turn 24) to 2,077 tokens (turn 25).

*What is discarded.* Detailed classifications, knowledge base searches and drafted responses are removed. By ticket 5 of that run, the full tool results of tickets 1-4 had left the context.

*What to check.* Print the summary message and confirm that the state needed to continue is present. In the Cookbook run the summaries retained ticket IDs, the category and priority given to each ticket, the team it was routed to, and overall progress. With that state intact, quality held: every ticket was still properly classified, prioritized, routed and answered.